Two engineers compare screens. Wei sees cards for repositories and access on the settings page for Claude in #mobile-app, and he can edit them. Ruth, in the same Slack channel, opens the same tab and doesn't find those cards.

The difference is a role. In Claude Tag, Claude in Slack, someone who has been made a channel manager for a channel gets two more cards on the **Tools and access** tab of that channel's Configure page: **Access bundles** and **GitHub repositories**. A channel manager can edit both. Wei has been made one for #mobile-app, and Ruth has not.

Wei reaches the cards through the **Configure** link in the footer of a Claude reply, or by sending `@Claude !configure`, signed in to his Claude organization on claude.ai. For Ruth to edit them, she would need to be made a channel manager for that channel.